**Disk pressure in self-hosted Claude Managed Agents on Docker Compose**

In a Docker Compose installation of self-hosted Claude Managed Agents, session volumes sit on the same Docker disk as the PostgreSQL database. Files that agents write therefore compete with the database for space, and the right cleanup depends on how far the disk has filled.

While space is only low, cleanup is orderly. The operator copies needed files from sessions that are finished or past the idle limit, archives the finished ones from an API client, and exports `COMPOSE_PROJECT_NAME` if the project name is custom. Then, in the directory with `docker-compose.yml`, `docker compose exec sandbox cma-clean-workspaces now` permanently deletes the volumes of archived sessions and those past the idle limit. Pruning volumes is the wrong substitute, as live sessions can lose files to it.

A `529` error on requests that write data may signal the later stage and calls for an immediate check, for example `df -h` on Linux. Free space points to possible server load, and a retry is the answer. A full disk is urgent: PostgreSQL can stop within minutes, after which reads also fail.

Recovery then works on individual volumes. The output of `docker system df -v` lists them, with names of the form `<project>-ws-<session-id>`. After choosing an unneeded one, the operator locates its container using `docker ps --filter label=cma-server.session=<session-id>` and runs `docker stop`, which also removes that container. Any session filling the disk gets the same treatment. Because copying through a container fails in this state, files worth saving are copied on Linux directly to another disk:

```bash
(umask 077 && sudo tar \
  -C "$(docker volume inspect -f '{{.Mountpoint}}' <volume-name>)" \
  -cf - . > <file-on-another-disk>)
```

Running `docker volume rm <volume-name>` then erases the volume's files permanently, and the database can be restarted.